**`has_more` on directory responses**

`has_more` tells a caller of the Claude Compliance API's directory endpoints, such as List organizations and List organization users, whether another page exists. When it is `true`, the response's `next_page` value goes back unchanged as the `page` query parameter of the following request.

```json
{
  "has_more": true,
  "next_page": "page_8aW5kZXgicG9zaXRpb25fdG9rZW5fOTE0"
}
```

This token scheme differs from the Activity Feed's, which paginates with `before_id` and `after_id` cursors.